**Claude built me a great habit widget for my iPhone and my roommate wants it. I copied the link and sent it over, but it won't open for her. What's the trick?**

There isn't one: custom widgets made with Claude for iOS can't be shared, in the app or on the web. You can copy a widget's link, but that link opens only for you, which is why it fails for your roommate. She can ask Claude for her own widget in a chat instead. For that she needs a Pro, Max, or Ultra plan, where widgets are in beta, and the latest Claude app on iOS 26.4 or iPadOS 26.4 or later.